Users in an interactive product have the most need for frequent word from an agent, and they may see tool calls begin with no introduction and continue with little to read. Begin troubleshooting by verifying that the model's updates reach the client. Part of the quiet can also come from the model itself, since Claude Fable 5.2 at times produces sparse user-facing text across long tool-calling runs and may skip announcing its first call.